Every build of Dmitri's virtual reality training app now prints warnings that some of the calls it makes are deprecated. He inherited the code from a contractor, it targets an older SDK, and he has been asked to bring it up to date.

Both halves of his problem are the stated purpose of hz-api-upgrade, a skill in the Meta VR plugin on the Claude marketplace. The skill upgrades Meta VR apps to newer Horizon OS SDK versions. Its description gives two occasions for use: updating SDK versions, and fixing deprecated API warnings.

It works with migration guides, deprecated API replacements and a changelog. For Dmitri, the replacements address the warnings in his build, while the migration guides and changelog concern the move to the newer Horizon OS SDK. He installs the plugin through "Add to Claude" on its listing.